Claude Chat and Claude Cowork are two ways of working with the same Claude. Chat is a conversation, and the user steers it turn by turn. Cowork is a delegation: the user describes the goal, Claude works across the user's files and tools, and the user comes back to a finished result. The two modes differ in how the work is carried out and in how closely the person is involved along the way.